A product manager at a concert promoter wants to see an AI setup in which the seats her staff put on sale are the same seats a fan's assistant can sell, with no second copy of the inventory to keep in step. The GitHub repository anthropics/commerce-agents has a demo built that way. Its entertainment example, in `examples/entertainment/`, is called ACME Tickets. It runs both of the repository's agents, the storefront agent for ticket buyers and the merchant portal agent for the seller, over one shared ticketing engine. Because there is a single engine, changes applied in the portal land on the seats the storefront sells. To look at both sides at once, she starts both web apps over one API:

```bash
python scripts/run_demo.py entertainment --all
```